The tool search tool lets Claude search a catalog of tools and load only the definitions that a request needs. On Claude Platform it is available through the Messages API at `/v1/messages`, and it can also be included in requests sent through the Message Batches API. Managed Agents does not offer the tool search tool.